**Getting a SQL query on screen unchanged before the turn ends**

Consider an agent on Claude Sonnet 5.6 that should display a SQL query, character for character, while it keeps calling tools through the Claude API. The recommended design is to supply Claude with a tool whose job is sending a message to the user. Relying on the notes Claude writes ahead of tool calls would not work, since the application receives only a summarized version of them. Those summarized notes are the beta feature named progress updates.